# Four outcomes when an Auto mode verdict doesn't arrive in Claude Desktop

On an LLM gateway deployment of Claude Desktop, Auto mode's safety review is done by default by the model provider behind the gateway. The provider's decision on each action is called a verdict. When a session asks for this review and the gateway or provider doesn't meet the requirements, the user sees one of four outcomes.

**A card or notice.** Claude Code's built-in safety check takes over. A Code session on the device displays a card titled **Auto mode switched to its built-in safety check for this session** and holds the turn until the user selects **Continue**. Tasks, scheduled tasks in Code, and Code sessions on SSH hosts show those words as a notice while the turn continues.

**No message.** If the `tool_use` IDs are rewritten, or the provider answers that it couldn't run the review this time, work continues and the built-in check reviews actions. In Claude Desktop 18.57950.2 and later, where the provider refused to judge a call or found the conversation too long, Claude Code instead refuses an edit or a file command such as `touch` in the working directories, and asks nobody.

**Blocked actions.** When the `safeguard_results` field arrives in an unreadable form, actions that need a review don't run and show as `Blocked`. The turn can stop with the card `Auto mode’s safety check was unavailable`, and a task also shows a notice beginning `Auto mode is unavailable`.

**Failed turns.** Some errors, such as `401`, make every Auto mode turn fail.

The built-in check ends for all organizations on February 16, 2027. After that it reviews actions in none of these cases, and an action that needs a review but gets no verdict waits for a user's approval or doesn't run.